A university's IT architect maintains two local Microsoft 365 connector entries for Claude Desktop in `managedMcpServers`. One of them has `tenantId` set to `organizations`. She plans to add the blocked Microsoft Purview sensitivity labels to the first entry only and let it govern both.

Three rules change that plan. A `sensitivityLabels` list covers just the entry that contains it, so each local Microsoft 365 entry needs its own copy. Any entry that has a list must give the tenant's GUID as its `tenantId`. The values `common`, `organizations`, and `consumers` aren't accepted there, so she replaces `organizations` with the university's tenant GUID. Finally, a list can hold up to 48 labels. Sublabels have to be listed individually to be blocked, so she counts those when checking her total.